`catalyst-calendar`, an equity-research skill in Anthropic's anthropics/financial-services repository, calls conference attendance lists valuable and poses the question they answer: "which companies are presenting and which are conspicuously absent?" A separate note observes that some catalysts are recurring, with monthly industry data as the example, and says to build a template for them and auto-populate it.